**If I log the full response body from Anthropic's token exchange, will it tell me which check my JWT failed?**

It won't. Workload Identity Federation answers every assertion denial identically: status `401`, error type `authentication_error`, message `Authentication failed`. A wrong issuer, an unknown signing key and a claim mismatch all look the same in the body. This is deliberate, because a distinguishable error would let a caller probe how a federation rule is configured. The real deny reason is recorded on that attempt's entry in the Claude Console's authentication history, at `https://platform.claude.com/keys/workload-identity?tab=history`. Find your attempt there and read its reason, such as `match_subject_prefix` for a `sub` claim that the rule rejected.